**`ANTHROPIC_BASE_URL` and remote managed settings in Claude Code**

`ANTHROPIC_BASE_URL`, or a configured provider, can affect whether Claude Code uses remote managed settings. Remote settings are the highest-ranked managed source, delivered from claude.ai as server-managed settings or by a Claude apps gateway. With a provider or `ANTHROPIC_BASE_URL` set, Claude Code may skip this source. An administrator in that situation should check the fetch outcome on a machine to learn whether the remote source is applied or skipped.